**My impression is that I don't need to learn hana-cli commands to use the SAP HANA CLI plugin, and can simply tell Claude what I want. True?**

True: once the connection credentials are configured, the SAP HANA CLI plugin for Claude Code is used by asking Claude in natural language. Its marketplace listing offers these examples: "What tables exist in my HANA database?", "Show me the most expensive SQL statements", "Export the PRODUCTS table to CSV", "Profile data quality for the ORDERS table", "Compare schemas between DEV and PROD", "List all user privileges and run a security audit", "Check system health and memory usage", and "Generate a CDS entity definition for my table".